To report finished daylight simulations, an architecture firm's design assistant pastes the output into a plain chat message with a homemade job number, hoping Claude connects it to the tool call that started the job minutes earlier.

Async tools on the Claude Messages API make that link explicit. The outcome travels as another `tool_result` block that reuses the original call's `tool_use_id`. The same ID therefore shows up twice among the results in `messages`:

```json
{ "type": "tool_result", "tool_use_id": "toolu_01", "content": "Simulation started.", "status": "running" }
```

```json
{ "type": "tool_result", "tool_use_id": "toolu_01", "content": "The east rooms miss the daylight target." }
```

The first is the running result, sent right after the call, which leaves it open. The second, in a later `user` message, is the final result, which ends it.

This works for custom tools on Claude Opus 4.8 and newer models, such as `claude-opus-5-6`, with `{ "type": "wait_20261101", "name": "wait" }` in `tools`. On an older model, a late result returns a 400 error.